**What's the smallest test I can run to confirm that files really survive between two separate API calls with code execution?**

Have Claude write a file in one request and read it in the next. This Python SDK example uses `claude-opus-5-6`:

```python
import anthropic

client = anthropic.Anthropic()
tools = [{"type": "code_execution_20250825", "name": "code_execution"}]

response1 = client.messages.create(
    model="claude-opus-5-6",
    max_tokens=4096,
    messages=[{"role": "user", "content": "Write a file with a random number and save it to '/tmp/number.txt'"}],
    tools=tools,
)

response2 = client.messages.create(
    container=response1.container.id,
    model="claude-opus-5-6",
    max_tokens=4096,
    messages=[{"role": "user", "content": "Read the number from '/tmp/number.txt' and calculate its square"}],
    tools=tools,
)

print(response2.to_json())
```

The first call omits `container`, so it gets a new sandboxed container. The second passes that container's ID and carries only a new user message, so the number has to come from the saved file. Reuse works until the container expires, 30 days after creation.